Helping children with schoolwork is one of the uses that employees found for Claude outside the office, along with other personal tasks at home. Anthropic's financial services guide to building autonomous AI agents cites this habit to show how complete the cultural transformation has been at an organization that deployed Claude to all 700 of its staff: Norwegian Bank Investment Management (NBIM), which manages Norway's sovereign wealth fund.